**What does Claude do in Cowork's "Automatically approve" mode when it runs into something unsafe? Does the task just die?**

Not necessarily. In Auto mode Claude keeps working without asking about every step, and it reviews actions for safety, looking for problems like data exfiltration or prompt injection. Anything it judges unsafe is blocked automatically. After a block, Claude looks for a safer way to finish, or it pauses and asks you directly. If it keeps hitting blocks, it switches back to asking your permission for each step. Two limits apply: connector tools set to "Always allow" skip the review unless their connector marks them as destructive, and the check can miss risky actions.